**Claude already returns its diagram as a fenced `svg` block. Should my eval also screenshot it, and will the fence still render if I attach the file too?**

Don't screenshot it. Eval reports from the claude-api skill follow a "one slot per artifact" rule: the output goes into `Turn.attachments`, the trace turn's attachment array, exactly once. Skip the duplicate screenshot file, and don't depend on the fenced block in the response text.

On your second question, the fence loses its toggle. The full viewer automatically adds a "> Render" toggle to fenced `html`, `svg` and `json` blocks in an assistant turn's `content`, but it suppresses that toggle on any turn that already has attachments. The attachment then becomes the one rendered copy. All of this is full-viewer behavior; the lite report renders no artifacts.